**Q: Smallest Claude Enterprise plan? We have 12 people.**

The floor is 20 seats. Claude Enterprise plans require at least that many, so a plan sized at 12 seats falls below the minimum.

For context on what you would be buying: usage-based Enterprise plans use one seat type, the Enterprise seat, which is priced per user per month and billed annually. Each seat goes to one named person and includes Claude on web, desktop, and mobile plus Claude Code. If the team grows past the number you start with, more seats can be added at any point in the annual term, prorated for the rest of the billing cycle.